**Experienced with Helm, new to MCP tunnels in Claude Enterprise. What's the actual configuration surface of the tunnel stack?**

It comes down to proxy settings and chart values. Those two groups are what you configure for the MCP tunnel stack in Claude Enterprise, and Anthropic's "Configuration" reference covers them both.

Some orientation helps when reading it. Helm is the way to deploy the stack on Kubernetes, while Docker Compose is the way to deploy it on a Linux host. The word "proxy" also has two referents around this product. The stack's own proxy, `mcp-proxy`, connects to your MCP servers at runtime as configured in your routes. A forward proxy on your network, if you use one, carries only the stack's connections to Anthropic.